**Q: What does /recruiting-pipeline do?**

`/recruiting-pipeline` is a skill that ships with the Human Resources plugin for Claude Cowork. It runs the hiring-manager intake, the conversation where the manager defines a new role, and produces a complete role specification from it. You don't have to design the flow yourself, because the skill comes already structured to ask the intake questions in order and to write to a spec template. Treat it as a starting point: you can edit it with your own feedback so that it follows your standards. If your admin manages plugins and the Human Resources plugin isn't available yet, a plain prompt asking Cowork to walk you through the intake works without it.